**Prompt review: asking Claude Cowork about a cloud bill**

An infrastructure engineer drafts this request for Claude Cowork, working in a folder that holds the month's billing files:

```text
Look at this month's AWS costs and tell me what changed.
```

**No baseline.** The draft never says what to compare against. A single month is noise, while three months make a baseline.

**No threshold.** Without a cutoff, the reader faces a wall of numbers. A limit such as "more than 20% over" reduces it to a short list worth reading.

**No cause or owner.** A finding becomes useful when it names the likely cause and the owning team, so the reader knows where the anomaly came from and whom to talk to. The prompt should ask for both, and the folder should contain a record of who owns what, such as a tag-to-team mapping. With an owner on every anomaly, the report works as a to-do list instead of an FYI.

The suggested prompt covers all three points:

```text
Compare this month's AWS costs to the trailing three-month average by service and tag:team. Flag any line more than 20% over trend, trace each to the workload or change behind it, and write the cost-anomaly report with an owner and recommended action for every item. Put a one-line summary for the infra channel at the top.
```

Two additions improve the draft further. Place a report you like in the folder, and Claude matches its structure and voice. Append "flag anything you're not confident about" to the prompt, and you know which findings to check first during review.